Kuliko AI, the Claude marketplace plugin that turns notes and documents into study material, lists five tools for generating, listing and saving that material:

```
generate_learning_resources
list_learning_resources
save_flashcards
save_notes
save_html_artifact
```

As the names indicate, one tool generates learning resources and another lists them, while the remaining three save flashcards, notes and an HTML artifact respectively.